The Wyndham Hotels and Resorts plugin for Claude handles points as well as hotel search. With it, users can explore how to use their Wyndham Rewards points, and how to maximize them, for free and discounted nights around the world. This exploration happens in conversation with Claude.